**Catching up on missed organization webhook events**

Catching up is a routine for users of organization webhooks, the Claude API beta feature that sends organization events to a registered URL. Run it at a regular interval, such as once a day, and also when you first add event types to an endpoint, after an endpoint outage, and after you turn an endpoint back on. Begin by confirming that the endpoint's `state` is `enabled`, then check the resources behind each event group you use. The routine is needed because Anthropic doesn't tell you about dropped events, disabled endpoints, or skipped events.